SQL Dialect is the first section of the generated skill template used by the data-context-extractor skill in Anthropic's data plugin (anthropics/knowledge-work-plugins). Its heading carries the company's warehouse type, and its body is filled by inserting the appropriate dialect section from another file, `sql-dialects.md`. In the template it looks like this:

```markdown
## SQL Dialect: [WAREHOUSE_TYPE]

[INSERT APPROPRIATE DIALECT SECTION FROM sql-dialects.md]
```